**How do I get a file into the container?**

*I'm new to this. I have a file ID, and I want that file to be available inside the container when I call Claude through the beta Messages API. How do I attach it?*

Add a `container_upload` content block to your message. In the Claude beta Messages API (POST `/v1/messages`), this block represents a file to be uploaded to the container. It needs `type: "container_upload"` and a `file_id` string, and it optionally accepts `cache_control`.

```json
{
  "role": "user",
  "content": [
    {"type": "container_upload", "file_id": "<your file id>"}
  ]
}
```

Files uploaded through this block are available in the container's input directory, so that is where to look for them.